# Briefing for admins and team leads: limits and controls in Claude Code 2.1.286

The Claude Code 2.1.286 release of September 30, 2026 touched five controls. Find the goal that matches yours.

**You want to cap spend in one Slack channel.** Open Claude Tag's spend limits page in admin settings. The release added an Add channel button there. It takes a channel ID or a Slack link and can set a limit on any channel, private channels included.

**You distribute plugins.** Check how each one is sourced. Plugin installs were changed to refuse an npm source that is a git repository or a folder, and plugin dependencies are installed from registry packages only.

**You want checks before commits.** Name a skill `verify` and include it among the project skills or user skills. The release improved commit guidance so that Claude is told to run that skill right before committing. Docs-only commits and tests-only commits are exempt.

**You need to bound retry traffic.** Failed API requests came under a single limit that spans the whole model call. At the default retry settings, one failing call sends no more than 14 requests.

**Your team shares claude.ai artifact links.** Reading such a link with the WebFetch tool was aligned with the Artifact tool's read. No artifact prompt appears while the session has network access on. While network access is off, each artifact gets one prompt. Where only the user can answer, an approval from auto mode no longer counts.